**Q: Experienced with the media side of the Zoom Video SDK for Web, new to the rest. What are the calls to send a chat message, begin a cloud recording and turn on live transcription?**

Each action is a method on its feature client, an object obtained from the main `client`. A chat message is sent with `chatClient.send()`, cloud recording begins with `recordingClient.startCloudRecording()`, and live transcription begins with `transcriptionClient.startLiveTranscription()`. All three are awaited.

```javascript
// Chat
const chatClient = client.getChatClient();
await chatClient.send('Hello!');

// Recording
const recordingClient = client.getRecordingClient();
await recordingClient.startCloudRecording();

// Transcription
const transcriptionClient = client.getLiveTranscriptionClient();
await transcriptionClient.startLiveTranscription();
```

The chat call takes the message text, while the recording and transcription calls are shown with no arguments in the Zoom plugin's Video SDK for Web guide.